`applies_to_all_workspaces` is an optional boolean body parameter of the Claude API's beta Update Federation Rule endpoint. Set to `true`, it enables the federation rule for every workspace in the organization, including workspaces created later. Set to `false`, it is rejected with 400 if no workspace would remain enabled. A rule that has only a legacy `workspace_id` binding continues to mint tokens.

```json
{"applies_to_all_workspaces": true}
```